Leaving a setting out of an update doesn't clear it on a Claude Managed Agents (beta) agent whose `multiagent` type is already `multiagent_20261001`; the stored value stays. A developer who drops the `advisor` field from an update, hoping to end consultations with the advisor model, finds that the agent still has its advisor. The rule also saves work, since `subagents` and `workflows` need not be repeated. Removal takes an explicit value: update the agent with `advisor` set to `{"type": "disabled"}`. Neither this type nor advisor models are available on Amazon Bedrock.